**Who removes stale thinking blocks, the client or the API?**

Thinking blocks in turns reinserted behind a summary from threshold compaction (Claude API, beta) fail the prefix check on models with preserved thinking, so something has to remove them. The job can move to the server side. To do so, send the beta header `thinking-binding-controls-2026-08-01` and, in the thinking block binding settings, set `prefix_mismatch_behavior` to `"drop_block"`. Check the model first. Claude Haiku 5.5 and Claude Sonnet 5.5 honor this only alongside `thinking: {"type": "adaptive"}`; paired with a different thinking setting, they need the blocks filtered out by the application.